To act on a call from Claude to one of its own tools, an application needs the name of the tool and the arguments as a JSON object. After pulling out the arguments and doing the work, for example making an HTTP call or writing a file, it reports the output on the following request. In the Claude API, the name and arguments come in a `tool_use` block, and the output of the user-defined tool goes back in a `tool_result` block.